**Getting an agent to report on its own work**

*Reading long transcripts to debug my Claude Managed Agents agent is slow. Can I get a recap from the agent itself?*

You can ask for one in the agent's system prompt. Adding logging instructions there, so that the agent summarizes what it did and what it found, is a recommended debugging technique for Managed Agents (beta). An example instruction:

```text
When you finish, summarize what you did and what you found.
```

The wording is yours to choose. Use the recap together with the session's own records: `session.error` events report errors, and the **Tools** tab in the Inspector panel of the Claude Console's session viewer shows each tool's failures.